**Q: Once Step 4 of the clinical-trial-protocol skill finishes, I have my full protocol in a single file, right?**

Not yet. Step 4 (Clinical Protocol Operations and Statistics) of the skill, which belongs to Anthropic's healthcare plugin in the anthropics/healthcare repository, generates the final protocol sections, but its closing notes say that the sections are generated and not yet concatenated at that point. The content is still split across `waypoints/02_protocol_foundation.md`, `waypoints/03_protocol_intervention.md` and `waypoints/04_protocol_operations.md`. The user must proceed to Step 5, which joins the sections and creates the final concatenated protocol in `waypoints/protocol_complete.md`.